A graduate student has been told by a labmate that an add-on from Anthropic's catalog would help with her analysis scripts, and she has Claude Code open but does not know how to get it onto her machine.

Plugins from the `claude-plugins-official` marketplace, kept in the GitHub repository anthropics/claude-plugins-official, install directly through Claude Code's plugin system. There are two routes. If she knows the plugin's name, she runs this command with the name in place of `{plugin-name}`:

```
/plugin install {plugin-name}@claude-plugins-official
```

The part after the `@` sign is the marketplace's name. If she cannot remember the exact name, she can browse for the plugin under `/plugin > Discover`. In either case the repository's README asks her to make sure she trusts the plugin before installing, updating or using it.